About 4% of the Rust code sat inside "unsafe" blocks, most of them single-line pointer operations at the boundaries with C/C++. Anthropic reported this figure on July 16, 2026 as an example of a migration tradeoff. It describes the port of Bun from Zig to Rust that Jarred Sumner, Member of Technical Staff at Anthropic, ran using Claude Code, and which had reached production by that date.